**The primary thread's stream carries run-thread tool calls**

The primary thread, the session-level event stream in Claude Managed Agents (beta), is where tool calls from a dynamic workflow run's threads appear: custom tools, tool confirmations, and sandbox tools on a self-hosted sandbox. Handle each `agent.tool_use`, `agent.mcp_tool_use` or `agent.custom_tool_use` event on arrival. Don't hold off until a `requires_action` idle, because the session stays `running` and sends no `session.status_idle` while other threads of the run are working.